# Reference: messages reworded in Claude Code 2.1.268

Several items in the Claude Code 2.1.268 changelog concern the content or timing of a message. Each entry below names a message and states what it does from that release.

**"Usage credits required for 1M context."** The text now says that usage credits turned on in the middle of a session take effect after restarting Claude Code.

**MEMORY.md truncation warning.** The warning reports how many lines were cut and where the cut starts.

**"N MCP servers need authentication."** This startup notice announces each server once, rather than repeating at every launch.

**Auto mode denial.** This message goes to Claude when an action is blocked in auto mode. It names the rule responsible, and it asks Claude to try a safer method and finish unrelated work before stopping to ask the user.

**Terminal permission prompt for artifacts.** The prompt now leads with the ask's question.

**Code Review follow-up note.** A new note appears under the still-open findings list in follow-up reviews. It explains that resolving a finding's thread, not just replying to it, stops later reviews from counting the finding as open.

Two of these entries point to a specific step for the reader: restart Claude Code after turning on usage credits mid-session, and resolve the thread of a Code Review finding that should no longer count as open.